**Working with structured Sanity content from Claude**

Someone who keeps structured content in Sanity and wants to create it, query it or manage it directly from Claude can use a connector built for that job. The Claude marketplace lists it under the name Sanity. As the listing describes it, the content stays the user's structured content in Sanity, while Claude is the place from which it is created, looked up and managed.